**Q: Minimum Python SDK version for typed `workflow_run.*` events in Claude Managed Agents?**

Version 1.13.0 or later, so a project still on a 0.x release has to upgrade. The SDK release that adds dynamic workflows to Claude Managed Agents (beta) ships types for every `workflow_run.*` event. It also types the configuration that turns the feature on: the `multiagent_20261001` block is `BetaManagedAgentsMultiagent20261001Params`, under that name in both Python and TypeScript. The block looks like this in Python:

```python
multiagent={"type": "multiagent_20261001", "workflows": {"type": "enabled"}}
```

Use the SDK's own types for both the block and the events. If your installed release doesn't have them, upgrade it. Don't cast values or silence the type checker to get an older release to accept them.